robots.txt rules let a site owner disallow crawling of media files, which keeps images and video out of Claude web search. The method works because Anthropic's search partners only index images and videos that their bots are allowed to crawl. Blocking the files in robots.txt prevents those bots from accessing them. Anthropic lists this option as applicable to images and video, unlike methods such as password protection that cover all content types.